**A showroom browser that no longer asks for the second step**

On a shared computer in a furniture showroom, a salesperson once told Claude to stop asking for two-step verification. The retailer's tooling developer wants that choice undone without visiting the store.

The beta sign-out endpoint of the Claude Enterprise Admin API, `POST /v1/organizations/users/{user_id}/sign_out`, does this as a side effect. It clears the record of browsers where the person chose to skip two-step verification, so the next sign-in on the showroom browser asks for the second step. It also removes the push-notification registrations for the person's phones, desktop apps, and browsers, so that Claude stops sending notifications to them.

The push removal is asynchronous. It usually finishes within a minute and in rare cases takes longer. A 200 response confirms neither step, so the tool shouldn't display them as verified. The call requires `write:members` and the header `anthropic-beta: admin-user-sign-out-2026-10-08`.